**Beginner question. When Security posture says a control has an "attestation," is that evidence that something was tested?**

It isn't. In claude.ai Security posture, an attestation is a person's recorded statement of how the organization stands on a control, where a control is one recommended setting or practice. It is someone's word, and it is separate from the result of any check. The person picks Completed (`completed`), Accepted risk (`accepted_risk`), or Failed (`control_failed`).

Most controls can carry one, though not necessarily all. That includes automatic controls such as `sso_enabled`, which Security posture checks against a recommended value. The check's outcome doesn't restrict this: an automatic control can be attested whether its check passes or fails.